Supersession, in Anthropic's `build-mcp-app` skill (part of the `mcp-server-dev` plugin), is the situation in which a newer MCP app widget has rendered while older instances of it remain mounted in the chat. A click on one of those stale widgets can still call `sendMessage`, the method that injects a visible message into the conversation. The skill recommends detecting the newer instance with a `BroadcastChannel` and making the older ones inert.

```js
const bc = new BroadcastChannel("my-widget");
```